**`bubblewrap` and `socat` for Claude Code Bash sandboxing**

`bubblewrap` and `socat` are the two packages to install on Linux and WSL2 before trying any other fix for Bash sandboxing startup or mid-session errors in Claude Code. Bash sandboxing runs Claude's shell commands in a sandbox that limits where they write and which hosts they reach. It can fail at two points: when Claude Code starts, or later, partway through a session.